What should come first when a saved login that has worked reliably starts getting authentication failures from the Claude API? Think of token age. A profile in the Anthropic CLI (`ant`) depends on a refresh token that eventually hard-expires, and frequent calls do nothing to postpone that. Apart from the Ruby gem, whose own documentation should be consulted first, the opening move before any other debugging is to re-run `ant auth login`.